# Annotated listing: reading a Claude API body line by line with `AsyncAnthropic`

The program below uses the async client of the Anthropic Python SDK to consume an HTTP response body piece by piece.

```python
import asyncio
import os
from anthropic import AsyncAnthropic

client = AsyncAnthropic(api_key=os.environ.get("ANTHROPIC_API_KEY"))


async def main() -> None:
    async with client.messages.with_streaming_response.create(  # (1)
        max_tokens=1024,
        messages=[{"role": "user", "content": "Describe a lighthouse."}],
        model="claude-opus-5-6",
    ) as response:
        print(response.headers.get("request-id"))  # (2)
        async for line in response.iter_lines():  # (3)
            print(line)


asyncio.run(main())
```

**(1)** A context manager is mandatory for `.with_streaming_response`, since it ensures that the response is closed. Synchronous code writes `with`, and async code writes `async with`.

**(2)** The header is read while the body is still untouched. Nothing in the body is read until a reading method is called.

**(3)** `.iter_lines()` is one of three piecewise readers, next to `.iter_bytes()` and `.iter_text()`. Async code loops over them with `async for`. The alternatives are awaited: `.read()`, `.text()` and `.json()` take the whole body, and `.parse()` produces the method's usual return object.

**What the listing isn't.** It hands you the body to stream yourself. Streaming Claude's output as events is covered by a separate SDK feature.

**The sibling property.** `.with_raw_response` loads the complete body at request time, unless the method streams its result (`stream=True`, for example). It returns an `APIResponse` on the synchronous client, with the `httpx2.Response` at `.http_response`. On the async client it returns an `AsyncAPIResponse`, where `.parse()`, `.read()`, `.text()` and `.json()` all need `await`.